Claude in Chrome saves every conversation to the user's history. Its sessions live with the account, not with the machine, so a session begun in Chrome can be picked up on desktop or mobile without explaining the task again. A skill that the user saves in the extension's side panel also runs from any surface.